**List Telemetry Destination Workspaces and `workspaces.type` of `all`**

List Telemetry Destination Workspaces, the Claude API's beta endpoint at `GET /v1/organizations/telemetry_destinations/{destination_id}/workspaces`, normally returns the entries on a telemetry destination's workspace list. There is one exception. A destination whose `workspaces.type` field is `all` doesn't have a workspace list at all, so the endpoint has nothing to enumerate for it and the page that comes back is empty.